**Why a bare `Error` is avoided for failed checks**

A caller has no way to distinguish a bare `Error` from anything else, and for that reason the CLAUDE.md of anthropic-sdk-typescript advises contributors against throwing one. For a check that fails, such as a header name passed to `buildHeaders` that isn't a string, or options that can't be combined, it asks for the standard types where any JavaScript library would use them: `RangeError` for an out-of-range value and `TypeError` otherwise.